**Writing a test for schema failures: what behavior do I assert?**

*I'm mocking Claude API responses for each `stop_reason`. For `schema_enforcement_failed`, my draft test expects us to parse what we can and proceed. A reviewer flagged it.*

Your reviewer is right. That value means the output never matched the schema you supplied, and the correct handling is to discard it and execute no tools. Your test should therefore assert two things: the content isn't passed along, and the tool runner is never invoked. The TypeScript under test can be as small as this:

```typescript
if (response.stop_reason === "schema_enforcement_failed") {
  throw new Error("Output never matched the schema; discarded");
}
```

Place the check ahead of any parsing or tool execution. The `stop_reason` value that tells you to execute a tool is `tool_use`.